User profiles come in a pair for a platform's customer who serves Claude to their own customers, and the platform records which profile is which. The first is set up through the onboarding steps for internal use only, and its requests go through a workspace with Enterprise Frontier Safeguards (EFS) on. The second carries requests from the customer's own customers through the workspace without EFS. The platform treats those downstream customers together as one customer without EFS.